An embroidery business has a working agent that loads stitch patterns into desktop machine software. A new hire reading the code is puzzled that screen dimensions are sent and that every call has the same tool name.

She is looking at the earlier computer use tool on the Claude API, `computer_20251124`, which needs the beta `computer-use-2025-11-24`. Its entry is named and sized:

```json
{"type": "computer_20251124", "name": "computer",
 "display_width_px": 1280, "display_height_px": 800}
```

The action Claude requests arrives in `input.action`, so the loop branches on that field. This form keeps working on the models and platforms that offer it, Claude Opus 5 being one model that accepts it. Claude Opus 5.6 and Claude Sonnet 5.6 return a 400 for it. The current form, the computer toolset `computer_toolset_20260801`, can't share a request with it.